Both the TypeScript and PHP versions of `pushMessages` on the Claude API tool runner (beta) need two messages to deny tool calls. The first is the assistant message, carrying the content of the message the runner yielded. The second is a user message whose content holds a `tool_result` for every call.

```typescript
runner.pushMessages(
  { role: "assistant", content: message.content },
  { role: "user", content: toolResults }
);
```

If you push only the assistant turn, the tools still run.